Naming the template file in a prompt, for example "draft it in prd-template.docx", tells Claude Cowork which structure to use for a PRD (product requirements document). The draft then follows the team's section order and depth. As a result it reads like one of the team's own documents and not like a generic spec. The template belongs in the working folder, the folder on the user's machine that Cowork reads from.